People who research products often do not have to retype their comparison instructions every time. Typing "/" and picking a saved entry makes Claude follow the directions used before. In Claude in Chrome, the browser extension for paid plan subscribers, that saved entry is a skill, created by asking Claude to save the workflow as one. The exception is the classic side panel, where a previous prompt is stored as a shortcut.